**Which miss reason shows up if I change `tool_choice` or `thinking` mid-conversation?**

Expect `unavailable`. Cache diagnostics on the Claude API returns that type when diagnostic information wasn't available, although the request itself was processed normally. It includes the case where `model`, `system` and `tools` match but another prompt-affecting parameter differs: `tool_choice`, `thinking`, `context_management`, `output_config`, `output_format`, or the set of active `anthropic-beta` headers. It also covers very long conversations where the divergence lies beyond the comparison horizon, too deep in the message list to be compared.

Keep those parameters constant for the lifetime of a cached conversation. If `unavailable` persists, fall back to the manual troubleshooting checks for prompt caching.